Dagster+ MCP is a Claude marketplace plugin that goes beyond reading data from a Dagster+ deployment. Its listing names three kinds of action a user can take based on what an investigation turns up: materializing assets, launching or rerunning work, and creating alert policies. All three can be done directly from the conversation with Claude, the same place where the run logs and Insights were examined.